C1.ai integrates with the Claude Compliance API, the Anthropic interface that security and compliance platforms use to monitor Claude activity, to bring identity governance to both Claude Enterprise and Claude Platform. The integration provides usage-informed access reviews, dormant-account detection, and automated lifecycle workflows. It extends to Claude the same identity governance that C1.ai customers already run across the rest of their stack.